**Q: My 1,500-token prompt caches fine on Claude Sonnet 4.6 but never on Claude Haiku 4.5. Same request. What gives?**

The two models have different minimum lengths for prompt caching. Your 1,500 tokens clear the bar for Claude Sonnet 4.6 and fall well short of the one for Claude Haiku 4.5.

| Minimum cacheable prompt | Models |
| --- | --- |
| 1,024 tokens | Claude Opus 4.8, Opus 4.1, Sonnet 5, Sonnet 4.6 |
| 2,048 tokens | Claude Mythos Preview, Opus 4.7 |
| 4,096 tokens | Claude Opus 4.6, Opus 4.5, Haiku 4.5 |

A prompt under the minimum is processed uncached, with no error. The values apply wherever the model is available on the Claude API, Claude Platform on AWS, Claude Models on Google Cloud (Google managed) and Claude in Microsoft Foundry.